**My rendered PDF pages come out huge. How does the Cookbook's Haiku sub-agent example size them down and encode them?**

In the Claude Cookbook recipe "Using Haiku as a sub-agent," the Python function `pdf_to_base64_pngs(pdf_path, quality=75, max_size=(1024, 1024))` handles both steps. Only a page image wider or taller than `max_size` is shrunk, using `image.thumbnail` with LANCZOS resampling. Every page image is then saved as PNG into an in-memory `io.BytesIO()` buffer and converted to a base64 string. This is the part that runs for each page, where `image` is the page's PIL image:

```python
if image.size[0] > max_size[0] or image.size[1] > max_size[1]:
    image.thumbnail(max_size, Image.Resampling.LANCZOS)
image_data = io.BytesIO()
image.save(image_data, format="PNG", optimize=True, quality=quality)
image_data.seek(0)
base64_encoded = base64.b64encode(image_data.getvalue()).decode("utf-8")
base64_encoded_pngs.append(base64_encoded)
```

The function returns `base64_encoded_pngs`, a list with one string per page.